**`ALLOWED_ORIGINS` and `MCP_INSPECTOR_ALLOWED_HOSTS` behind a proxy**

`ALLOWED_ORIGINS` has to name the public origin when the MCP Inspector sits behind TLS or a reverse proxy, because the browser's `Origin` header then no longer matches the bind host. `MCP_INSPECTOR_ALLOWED_HOSTS` is also needed if the proxy rewrites `Host` to a name that is not in `ALLOWED_ORIGINS`; otherwise the backend answers `403`.

```
ALLOWED_ORIGINS=https://inspector.example.com
MCP_INSPECTOR_ALLOWED_HOSTS=inspector.example.com
```

Writing `.example.com` with a leading dot covers a domain and its subdomains.